A bot written by Kwame, a freelance developer, sometimes fails to get into a password-protected video session, and his logs don't say why. He is using the Zoom Video SDK for Linux, where session events reach an application through the C++ callback interface `IZoomVideoSDKDelegate`. The API reference in the partner-built Zoom plugin (anthropics/knowledge-work-plugins) lists five session callbacks:

```cpp
virtual void onSessionJoin() = 0;
virtual void onSessionLeave() = 0;
virtual void onError(ZoomVideoSDKErrors errorCode, int detailErrorCode) = 0;
virtual void onSessionNeedPassword(IZoomVideoSDKPasswordHandler* handler) = 0;
virtual void onSessionPasswordWrong(IZoomVideoSDKPasswordHandler* handler) = 0;
```

The join and leave callbacks take no arguments. `onError` passes two values, a `ZoomVideoSDKErrors` code and an integer detail code, and Kwame can log both. A needed password and a wrong password have separate callbacks, so a log line in each tells the two cases apart. Both of them receive an `IZoomVideoSDKPasswordHandler* handler`.